## Record first, then decide whether to go on

The last assistant message of a run belongs in the saved conversation just as the earlier ones do. Python code that keeps its own copy of a streaming Claude API tool-runner session (beta) achieves this through ordering: it appends each turn's message before deciding whether to continue. A turn that asked for a tool, or one that was paused, moves on to the next step, and anything else, `max_tokens` for example, stops immediately. The message comes from `stream.get_final_message()`, and the decision reads its `stop_reason` for `tool_use` or `pause_turn`.

```python
history.append({"role": "assistant", "content": message.content})
continues = message.stop_reason in ("tool_use", "pause_turn")
```